Ingrid works on the payments service inside a monorepo holding hundreds of projects. Each time she starts Claude Code in a separate git worktree, the whole repository gets checked out, even though she touches only her service and one shared library.

Claude Code 2.1.76 (March 14, 2026) added a setting aimed at large monorepos like hers: `worktree.sparsePaths`. It applies to `claude --worktree` and checks out only the directories she needs, using git sparse-checkout. Ingrid names her two directories in `worktree.sparsePaths` and then starts as usual:

```bash
claude --worktree
```

That version also improved `--worktree` startup performance by reading git refs directly and skipping a redundant `git fetch` when the remote branch is already available locally.